A Python research assistant for a newsroom streams tool-using answers from Claude and appends each one to the conversation. The developer copied the design from a Go colleague, who never trims stored turns after a model switch.

That habit doesn't carry over. `BetaRefusalFallbackMiddleware`, the Python client-side refusal fallback middleware (beta), retries refusals on listed models and marks each handover with a `fallback` block. From a history turn with such a block, the Python, TypeScript and Ruby SDKs take out the `fallback` blocks and nothing more.

After a fallback partway through a stream, the developer must trim the turn. Find its last `fallback` block, and leave out what precedes it among thinking blocks, `connector_text`, all `tool_use` blocks, and any `server_tool_use` lacking a result. The C#, Go and Java middleware handle that removal automatically, which explains the colleague's simpler code.